Router savings in a Claude cost search exist only on the full traffic distribution. A difficulty router uses a predictor to decide which requests need the big model. Evaluated on a hard subset, it defeats itself: every request goes to the big model and the routing overhead is paid for nothing. Even on full traffic, the savings are paper-only until the predictor has been tested.